**Worked example: mapping a campaign to Ads Creation & Copy - Automations.app**

Suppose a small bicycle shop wants to promote a spring tune-up offer. This hypothetical case shows how the shop's tasks line up with Ads Creation & Copy - Automations.app, a plugin in the Claude marketplace that creates paid ads and writes ad copy through 12 ad creation skills. The capabilities described are the ones its listing claims.

1. **Choose the input.** The plugin works from a website URL, an offer, or a brand kit. The shop could supply the tune-up offer itself, or give the address of its website.

2. **Produce the creative.** The shop asks for headlines, hooks, and CTAs (calls to action), all of which the plugin writes. For visuals, it can request a static ad concept or a carousel one. If the shop wants video, the plugin scripts UGC (user-generated content) video ads.

3. **Plan a comparison.** With two candidate hooks in hand, the shop has the plugin plan a creative A/B test, which sets one version of an ad against another.

4. **Check the destination.** The plugin audits landing-page message match, so the shop can examine whether its tune-up page agrees with the ad. Conversion tracking is the other subject that the plugin audits.

5. **Address earlier visitors.** For people who saw the offer and did not book, the plugin drafts retargeting copy.

The shop may add Poptin lead capture, which is optional. According to the listing, the plugin requires no ad account.